**`/skills` and the `claude.ai sync` label**

`/skills` opens a menu in Claude Code that shows which skills synced from the user's claude.ai account, listing them under the label `claude.ai sync`. The `/context` command groups synced skills under that same label. In the `/` command menu, synced skills carry a mark showing that they come from claude.ai. These labels let a user tell where a skill originated.